`OfAdvisorTool20260301`, `anthropic.BetaAdvisorTool20260301Param` and `anthropic.AnthropicBetaAdvisorTool2026_03_01` are the Go SDK's three identifiers for the Claude API's advisor tool (beta). All three embed the same date. The union field and the struct write it as `20260301`, while the beta constant separates the parts with underscores as `2026_03_01`.

```go
Tools: []anthropic.BetaToolUnionParam{
    {OfAdvisorTool20260301: &anthropic.BetaAdvisorTool20260301Param{Model: "claude-opus-5-6"}},
},
Betas: []anthropic.AnthropicBeta{anthropic.AnthropicBetaAdvisorTool2026_03_01},
```